**Q: Our product runs agents in a sandbox for each customer. Should Offline access be on in our Linked billing app?**

Yes. **Offline access** lets your app get refresh tokens, and the deciding question is how your back end bills. An agent in a sandbox is code you don't fully control calling Claude for a customer, and in that case you bill with the customer's own access token, which can charge only that customer. The same method applies if you want every billed request to use the customer's token. Both cases call for turning the setting on. A back end that bills only with the operator service account's own credential should leave it off. Linked billing is in beta on the Claude API.